Does simulation raise the hit rate of designed binders once confidence and interface filters have been applied? The writers of `references/thresholds.md` say they are aware of no published evidence that it does. Their file, part of the binder-gauntlet skill in anthropics/life-sciences, therefore confines molecular dynamics to one job, which is screening designs for red flags.